Monthly API credits are credits for the Claude API that come included with Claude Max, Ultra and Team plans. A subscriber claims them by linking a Claude Console organization to the plan. Their scope is limited. They can't be used in Claude Code or in the Claude apps, and that includes extra usage. They also can't pay for Claude usage in third-party apps that's billed through linked billing.